**Q: I've used pdfplumber for a while, but tables with complicated layouts give me trouble. What can I tune, and how do I debug it visually?**

Pass a settings dictionary to `page.extract_tables`. For complex layouts, the pdf skill's REFERENCE.md in Anthropic's anthropics/skills repository sets both `vertical_strategy` and `horizontal_strategy` to `"lines"`, `snap_tolerance` to 3 and `intersection_tolerance` to 15. For visual debugging of table extraction, it renders the page with `page.to_image(resolution=150)` and saves the result as `debug_layout.png`.

```python
import pdfplumber

with pdfplumber.open("complex_table.pdf") as pdf:
    page = pdf.pages[0]
    table_settings = {
        "vertical_strategy": "lines",
        "horizontal_strategy": "lines",
        "snap_tolerance": 3,
        "intersection_tolerance": 15
    }
    tables = page.extract_tables(table_settings)

    img = page.to_image(resolution=150)
    img.save("debug_layout.png")
```